# Review comments: an MCP client's plan for extension stage changes

A team maintains a Model Context Protocol client that uses a Beta extension whose stated destination is Core. Its plan contains three proposals, reviewed here against SEP-3392 (Extension Lifecycle, created 2026-09-25). R means the core protocol revision that would include the feature.

**Proposal 1: "Stop advertising the extension identifier as soon as R is released."**

Change requested. Revisions are negotiated per request, so the client cannot know beforehand whether a given server supports R. While the client still supports earlier revisions, it SHOULD keep advertising, so that an older server can fall back to extension behavior. When both sides are on R, the core behavior applies without negotiation. Drop the identifier once the client supports nothing earlier than R.

**Proposal 2: "Use `io.modelcontextprotocol.experimental/<name>` for early stages and switch identifiers on graduation."**

Change requested. That scheme was considered and rejected, because each stage change would force code and identifier edits. An identifier is fixed at creation. For Experimental and Beta extensions, read the `revision` string in the settings object. An absent value means the initial revision, and a peer that receives an unknown value SHOULD NOT enable the extension.

**Proposal 3: "Remove the Stable code path, since the destination is Core."**

Change requested. The destination tells implementers what to expect, but it is not binding, and the extension could still become Stable and remain an extension. In that case, do not expect a fresh identifier for each breaking change as SEP-2133 required. Behavior follows the negotiated protocol revision, which avoids carrying old and new behavior indefinitely. A new identifier appears only when both must coexist under one protocol revision.